For a first experiment, the developer of a veterinary supply ordering tool wants one small Python script that hands Claude a lookup result and prints what Claude makes of it. Thinking between tool calls is called interleaved thinking, and this Messages API request to Claude Opus 5.6 shows it:

```python
client = anthropic.Anthropic()
tool_use_id = "toolu_01D7FLrfh4GYq7yT1ULFeyMV"

response = client.messages.create(
    model="claude-opus-5-6",
    max_tokens=16000,
    thinking={"type": "adaptive", "display": "summarized"},
    tools=[{
        "name": "get_record",
        "description": "Get a product or supplier record by ID.",
        "input_schema": {
            "type": "object",
            "properties": {"id": {"type": "string"}},
            "required": ["id"],
        },
    }],
    messages=[
        {"role": "user", "content": "Do we have enough GAUZE-3?"},
        {"role": "assistant", "content": [{
            "type": "tool_use", "id": tool_use_id,
            "name": "get_record", "input": {"id": "GAUZE-3"},
        }]},
        {"role": "user", "content": [{
            "type": "tool_result", "tool_use_id": tool_use_id,
            "content": "stock: 12, weekly use: 9",
        }]},
    ],
)

for block in response.content:
    match block.type:
        case "thinking" if block.thinking:
            print(f"Thinking: {block.thinking}")
        case "tool_use":
            print(f"Tool call: {block.name}")
        case "text":
            print(block.text)
```

The `tool_use_id` in the result matches the `id` of the call. The response can open with thinking about that result. In a real loop, the assistant message is Claude's whole earlier response, including any thinking blocks.